Before changing a shared agent for everyone, the developer of an amateur-astronomy observing planner wants a single trial run served from the US. The agent's model currently has no geography set.

A session-level override in Claude Managed Agents (beta) does this. `inference_geo` pins the geography that serves a session's model requests, and it goes inside the `model` object of an `agent_with_overrides` value. Because `model` is replaced in full, the model `id` has to be restated next to it.

```python
session = client.beta.sessions.create(
    agent={
        "type": "agent_with_overrides",
        "id": agent.id,
        "model": {"id": "claude-opus-5-6", "inference_geo": "us"},
    },
    environment_id=environment.id,
)
print(session.agent.model.inference_geo)
```

The Python response echoes the pin at `session.agent.model.inference_geo`. The value is checked against the workspace's `allowed_inference_geos` at creation, and only this session is affected. On Amazon Bedrock, most session samples need changes, so consult Claude Managed Agents for Amazon Bedrock first.